A user could try to get an unlisted HTTP or SSE MCP server past a Claude Code allowlist by giving it the name of an approved server. That works only when `allowedMcpServers` has name entries and no URL entries. One URL pattern is enough to close the gap: names stop counting for remote servers, and each must match by address, apart from servers exempt from the allowlist check. The entry type that does this is `serverUrl`, which takes priority over `serverName`:

```json
{ "serverUrl": "https://mcp.sentry.dev/*" }
```